**What follow-up did Anthropic say it would do after its study of how skillfully people work with Claude?**

In the AI Fluency Index report of February 2026, which set a baseline from Claude.ai conversations, Anthropic described three planned directions. One was cohort analyses, comparing new users with experienced ones to see how familiarity with AI correlates with developing fluency. Another was qualitative research on the behaviors that aren't directly observable in Claude.ai conversations. The third was exploring causal questions, such as whether encouraging iterative conversations leads to greater critical evaluation, or whether other interventions could encourage it more effectively. Anthropic also said it would like to study fluency behaviors in Claude Code.